**We run every Claude coding task at `high` effort because we need the tests to pass. Is there a cheaper way to the same pass rate?**

Yes, and your test suite makes it possible. Whenever outputs can be checked, by tests or by some other verifier, use two passes:

1. Run every task at `low` effort.
2. Check the results.
3. Re-run only the tasks that failed, this time at `high` effort.

Anthropic's tests found this about 40% cheaper than running the whole set at `high`, with the pass rate unchanged. The pattern depends on the check, since it tells you which tasks need the second attempt. Treat the 40% as a directional internal result and measure it on your tasks.